**Q: Weird one: sometimes after a tool result, the Claude API gives me nothing back. Empty content, `end_turn`, a couple of tokens. Any idea what's going on?**

That matches a known Messages API case: an empty response of exactly 2–3 tokens with no content and `stop_reason: "end_turn"`. It typically occurs when the assistant turn is determined to be complete, particularly after tool results. Look for two common causes in your message history.

The first is a text block added immediately after a tool result. The history then shows user text after every tool result, and ending the turn follows that pattern. The second is sending a completed response back without adding anything, which leaves the turn finished. Start by fixing the message structure so that tool results go back without extra text.